**Q: Deploying the Earnings Reviewer managed agent: which env vars, which command?**

Three variables and one script. From the template's directory, `managed-agent-cookbooks/earnings-reviewer` in Anthropic's `anthropics/financial-services` repository, export `ANTHROPIC_API_KEY`, `FACTSET_MCP_URL` and `DALOOPA_MCP_URL`, then run the deploy script with the agent's slug as its argument:

```bash
export ANTHROPIC_API_KEY=sk-ant-...
export FACTSET_MCP_URL=... DALOOPA_MCP_URL=...
../../scripts/deploy-managed-agent.sh earnings-reviewer
```

Replace each `...` with your own value. The path is relative and climbs two levels to reach the `scripts` folder, so it resolves when you run it from the template's directory. The script uploads the skills, creates the leaf workers, and calls `POST /v1/agents` with the resolved configuration.